A Go command-line tool that explains server logs is told in code to use a saved login called "work", but a leftover key in the operator's shell keeps overriding it. Elsewhere the tool strips the key header by hand whenever one call needs a token.

Both annoyances end with the Anthropic Go SDK v2, the major version for API version `2026-10-21`. A single credential option passed to `anthropic.NewClient` is used as given, and no credential is read from the environment or a profile on disk:

```go
client := anthropic.NewClient(option.WithProfile("work"))
```

In v1, `ANTHROPIC_API_KEY` and `ANTHROPIC_AUTH_TOKEN` won over `option.WithConfig`, `option.WithProfile` and `option.WithFederationTokenProvider`.

A credential option placed on an individual request replaces the client's credential for that request. Passing `option.WithAuthToken` there is sufficient in v2, so the `option.WithHeaderDel("X-Api-Key")` that used to accompany it can be removed.